**Our developers open SSH sessions from Claude Desktop to a bunch of build boxes. Can the telemetry tell me which box a session actually ran on?**

Yes, in either of two ways. You can set `OTEL_RESOURCE_INCLUDE_HOST=1` on the remote machine, which needs the session's copy of Claude Code to be v2.1.326 or later. Or you can name each machine yourself with a custom attribute in `OTEL_RESOURCE_ATTRIBUTES`, such as `host.name=build-7`.

Decide by where you need the name to show up. With `OTEL_RESOURCE_INCLUDE_HOST=1`, `host.name` is present only in the OTLP resource block and not on metric datapoints. If you need the machine name on the datapoints themselves, pick the custom attribute.